**Tag filters ignore capitalization, right? Mine should match plenty of projects, but zero rows come back.**

They don't ignore it. Project tag values in the Usage and Cost Analytics API (reports by project and project tag, in beta with header `analytics-usage-cost-2026-08-24`) are case-sensitive. A filter for `research` won't match a value of `Research`, so match the case exactly.

When the case is right and the result is still empty, inspect the tag key, which is the tag's name. A value on a tag key that your organization hasn't created matches nothing. You can compare the key with the tag's name on the tags page in claude.ai, at `https://claude.ai/admin-settings/tags`.